Until now, Marek's test-fixing agent has lived on his laptop, where he starts it from a terminal whenever a colleague asks. His manager wants the whole engineering group to reach it at any hour, and the operations team is asking whether it should go in a container or run as a serverless function.

The agent is built on the Claude Agent SDK, the standalone Python and TypeScript package that embeds Claude Code's agent loop in an application. Anthropic's guide "Hosting the Agent SDK" is written for deploying such an agent as a service, and it covers both container and serverless deployments, the two options on Marek's table. He should read it with the operations team before choosing. If the service must also persist sessions to the company's own backend, the SDK's session storage feature handles that part.